**Which input does an approved tool run with in the Claude Agent SDK?**

An approved tool call uses the parameters that Claude asked for, unless the application hands back different ones. The decision is made in the `canUseTool` callback (`can_use_tool` in Python), which handles approval requests. To substitute other parameters, the callback returns them in its allow result, under `updated_input` in Python or `updatedInput` in TypeScript. Claude Code versions earlier than v2.1.207 required that field: an allow result lacking `updatedInput` was rejected, and a validation error denied the tool call.